Searching by client ID can be skipped whenever the Google Admin console already knows about the Claude Console app for Claude Models on Google Cloud (Anthropic managed). The administrator still decides **Scope** and **Access to Google data**, exactly as for a new app. If a person has asked for access, the path is **Apps pending review**, then pointing to the app and clicking **Configure access**. If the app appears under **Configured apps**, the administrator points to it and clicks **Change access**.